Removing the new tunnel install by mistake is possible while old and new installs of a Claude Enterprise MCP tunnel coexist. It happens when a removal command runs in the new install's directory or contains the new install's name, `mcp-tunnel-3`. To shut down only the replaced beta tunnel, go through each of its installs one by one and refer to each by its own name. Unless another name was chosen, that name is `mcp-tunnel`.